**I thought the compliance feed only captured changes. Surely just looking at a workspace's member list leaves no trace?**

It does leave a trace. The Claude Compliance API feed at `GET /v1/compliance/activities` records reads of workspace membership as well as edits, using two activity types. `platform_workspace_member_viewed` is logged when a single workspace member is viewed; it carries `user_id`, the tagged ID of the viewed member, along with `workspace_id`. `platform_workspace_members_listed` is logged when a workspace's members are listed; it carries `workspace_id` but has no `user_id` field. Both include an `actor` identifying who did the reading. Note the singular "member" in the first type name and the plural "members" in the second.